**Expanding Claude Security across an organization**

As more teams adopt Claude Security, the beta vulnerability scanning feature for Claude Enterprise accounts, an admin has two access questions to settle. One is which role-based access control (RBAC) roles may create Projects, the containers that hold scanned repositories. The other is who may view, triage, or manage all Projects. Admins answer both by configuring capabilities in custom roles.